Feeding the whole output file to a JSON parser produced a syntax error on line two. The developer, who maintains a greeting-card site where Claude drafts verses by the thousand, suspected a corrupt download.

The file is fine. The Message Batches API delivers results in `.jsonl` format: each line is its own valid JSON object and describes a single request, so the file is parsed line by line. A line holds the request's `custom_id` and a `result` object with a `type`. When the type is `succeeded`, the full `message` is included. Here is a shortened line from a Claude Opus 5.6 request:

```jsonl
{"custom_id":"my-first-request","result":{"type":"succeeded","message":{"id":"msg_01FqfsLoHwgeFbguDgpz48m7","type":"message","role":"assistant","model":"claude-opus-5-6","stop_reason":"end_turn"}}}
```

One more point matters for the parser: batch results use the API version of the request that created the batch.